Whether a Claude model uses the `computer_toolset_20260801` toolset or the older tool format depends on the model: it supports either the toolset or the earlier dated versions it was trained with, which can be checked per model in Anthropic's computer use documentation. The older format is one `computer` tool taking an `action` parameter, and each version has its own beta header. The Anthropic Computer Use Demo lists these versions in its sidebar as `computer_use_*` entries, corresponding to API types `computer_20241022` through `computer_20251124`.